**Four wrong assumptions about Claude Managed Agents streams in Go**

Each assumption below is natural for a Go programmer, and each is wrong for the beta session events API (`client.Beta.Sessions.Events`) in the Anthropic Go SDK.

**"Opening a stream returns `stream, err`."** `StreamEvents` has one return value, the SSE (server-sent events) stream. Its arguments are a context, the session ID and an `anthropic.BetaSessionEventStreamParams{}`. Failures surface through `stream.Err()` once iteration stops. `Events.Send` behaves the familiar way, with an error to check where it is called.

```go
stream := client.Beta.Sessions.Events.StreamEvents(ctx, session.ID, anthropic.BetaSessionEventStreamParams{})
defer stream.Close()
// send the user message here
for stream.Next() {
    // handle stream.Current()
}
if err := stream.Err(); err != nil {
    panic(err)
}
```

**"An error event means the turn is finished."** An `anthropic.BetaManagedAgentsSessionErrorEvent` is reported and then passed over. Work can remain open after it, so the handler prints `event.Error.Message` and the loop reads the next event.

**"Fields are available only after a type switch."** `stream.Current()` yields an `anthropic.BetaManagedAgentsStreamSessionEventsUnion`, and both `EvaluatedPermission` and `ID` can be read on that union as it is. This lets the loop test every event for a paused tool call first and run `current.AsAny().(type)` on the same event afterward.

**"A confirmation starts as allow, and a check rejects the bad calls."** The pattern runs the other way. The answer begins as a denial and is upgraded only when the approval function, which you write, returns true:

```go
current := stream.Current()
if current.EvaluatedPermission == anthropic.BetaManagedAgentsAgentEvaluatedPermissionAsk {
    result := anthropic.BetaManagedAgentsUserToolConfirmationEventParamsResultDeny
    if approve(current) {
        result = anthropic.BetaManagedAgentsUserToolConfirmationEventParamsResultAllow
    }
    // send result back to the session as a tool confirmation
}
```